A threat intelligence analyst has been asked to show her team how attackers actually use AI. She wants observed incidents organized in a scheme that security staff can compare against, not speculation.

Anthropic's analysis "Mapping AI-enabled cyber threats: Insights from the LLM ATT&CK Navigator," dated June 3, 2026, takes that approach. It maps a year of real-world AI-enabled cyberattacks onto the MITRE ATT&CK framework, and its stated purpose is to show how threat actors are weaponizing AI. Two features match her request. The material consists of real-world attacks covering a full year, and those attacks are placed on MITRE ATT&CK. When she cites the work in her presentation, the name to use is the LLM ATT&CK Navigator.